Priya has just joined a small tutoring company whose lessons run as video meetings inside its own app. Before she takes over the support inbox, she wants to know which problems other developers hit most often.

Anthropic's knowledge-work-plugins repository on GitHub has a document for this. Its partner-built Zoom plugin, a Claude plugin for planning, building and debugging Zoom integrations, includes a meeting-sdk skill with a reference file titled "Forum-Derived Top Questions (Meeting SDK)". The file is a checklist of what developers repeatedly ask about the Zoom Meeting SDK on Web, Mobile, Desktop and Linux. Its path is `partner-built/zoom-plugin/skills/meeting-sdk/references/forum-top-questions.md`. Topics include signatures, the two web views, hiding meeting info, join failures, captions, waiting rooms, raw data and performance.